`client.beta().organization().providers().google().projects().data_controls()` is a beta resource in the Anthropic Rust SDK with exactly two methods. `retrieve(DataControlRetrieveParams)` sends a GET and `update(DataControlUpdateParams)` sends a POST, both to `/v1/organizations/providers/google/projects/{project_number}/data_controls`. The `project_number` segment identifies the Google project. Awaiting either method returns `BetaGoogleManagedProjectDataControls`.

```rust
// params is a DataControlUpdateParams
client.beta().organization().providers().google().projects().data_controls().update(params).await
```